A technical writer installed a Claude Code plugin that relies on a second plugin, and the second one was missing. On an older version, rerunning the install only told her the first plugin was "already installed" and fixed nothing.

Claude Code 2.1.117 changed that. Running `plugin install` on an already-installed plugin now installs any missing dependencies instead of stopping at that message. The same release made `claude plugin marketplace add` auto-resolve missing dependencies from configured marketplaces, the sources that plugins are installed from.

One version earlier, 2.1.116 had made `/reload-plugins` and background plugin auto-update install missing dependencies automatically from marketplaces that the user had already added. On 2.1.117 she can rerun `plugin install` or run `/reload-plugins`; the second route needs the dependency's marketplace to be added already.